**Get Connector Request endpoint**

Get Connector Request is a Claude API endpoint, called as `GET /v1/organizations/connector_requests/{directory_connector_id}`. It retrieves an organization's Connector Request for a single directory connector, that is, one object gathering the requests that current members made for that connector. The endpoint belongs to the Connectors API, which is in beta and limited to Claude Enterprise organizations. Claude Platform (Claude Console) organizations and organizations with HIPAA readiness enabled cannot use it. Calls need the header `anthropic-beta: ce-connectors-2026-09-16`.